**No reason to store URLs on the connector? Edit the documents**

Suppose you can edit both OAuth metadata documents, no client on your own network reads them to sign in, tunnel hostnames in them are acceptable, and the authorization server doesn't add its issuer to the redirect. Tunnel OAuth configuration then isn't called for, and the documents themselves can give browsers one hostname and Claude a tunnel hostname. Applications that validate the `issuer` will see it change, and reconnecting might be necessary for connected members. For a Claude Enterprise MCP tunnel, this method is named split metadata.